Marguerite teaches an evening programming class and is following the Claude Academy course "Introduction to Model Context Protocol" a week ahead of her students. Her server works and her connection code prints the tools, but she hasn't yet seen everything cooperate on a real question.

Once the Model Context Protocol (MCP) client functions `list_tools()` and `call_tool()` are implemented, the course tests the complete flow through the main Python application:

```
uv run main.py
```

She then asks:

```
What is the contents of the report.pdf document?
```

In the course's walkthrough, Claude decides to use the `read_doc_contents` tool for this question. The application executes that tool through the MCP client, and the result goes back to Claude for the reply. One question therefore involves the client, the MCP server and Claude together, whereas `uv run mcp_client.py` tests the client's connection to the server.